**Decision guide: let a file expire, or delete it?**

A file stored through the Claude Files API ends in one of two ways. Either you call `DELETE /v1/files/{file_id}`, or the file reaches `expires_at`, its scheduled expiration time. With neither, it persists.

**Choose expiration when you know the useful lifetime at upload.** Add the form field `expires_in_seconds` to the upload request. It takes an integer from 3,600 (1 hour) to 7,776,000 (90 days). The result is reported as an RFC 3339 `expires_at` value, which is `null` for a file uploaded with no expiration. You get one chance to set it: the expiration cannot be changed later. After that time, content downloads (`GET /v1/files/{file_id}/content`) return 404, and Messages requests that name the file fail before inference begins.

**Choose deletion when the end depends on an event.** A job that finishes early can remove its file ahead of schedule with the DELETE request. Deletion is final, with no way to recover the file. API access ends shortly after the call, although active Messages API calls and their tool uses may still hold the file. Anthropic's data retention policy governs how user-deleted files are removed.

**Do not treat expiration as guaranteed deletion.** It is a lifecycle feature. When `expires_at` passes, the content can no longer be retrieved and stops counting toward your storage quota, but it may be retained for a limited period for safety review before being permanently deleted.

The two approaches combine well: set an expiration as a backstop at upload, and delete explicitly whenever the work ends sooner.